`BetaManagedAgentsBedrockMemoryStore` is the object type returned by the beta Archive a Memory Store endpoint for Claude Managed Agents on Amazon Bedrock, `POST /anthropic/v1/memory_stores/{memory_store_id}/archive`. It represents a `memory_store`, a named container for agent memories that is attached to a session via `resources[]`. If the store was already archived before the call, the endpoint returns it unchanged.